Step 2a of the wage-hour-qa skill, part of the employment-legal plugin in Anthropic's claude-for-legal repository, is a scaffold for a specific group of questions: back-pay computations, unpaid-overtime computations, and anything else that turns on the "regular rate" under the Fair Labor Standards Act (FLSA). Within that step Claude is told not to answer by multiplying the bare hourly wage by overtime hours. According to the skill, that shortcut produces the two most common errors it exists to catch.